`chatSessionRetentionDays`, `taskSessionRetentionDays` (earlier named `coworkSessionRetentionDays`), and `codeSessionRetentionDays` are Claude Desktop's retention period keys. Remove them from the device profile, including pre-outage values, before setting `bootstrapEnabled` to `false` to bypass an unavailable bootstrap server, the endpoint that returns per-user configuration. On Windows, delete them from the registry too, because Windows keeps values that a `.reg` file leaves out. Otherwise the app can delete idle sessions minutes after the restart, including sessions the server's settings keep, such as under a legal hold. Deleted sessions can't be recovered. The server's retention periods apply again when the app uses the server.